An API key that touched chat has to be rotated, and only the founder can approve certain fixes, such as patching some literal dates. Findings like these, along with anything that alters how the founder uses the Claude Managed Agent, are the only cleanup results Claude should bring up at close-out. Whatever Claude can fix by itself, it repairs without comment. That standard of silence governs the hygiene sweep in the `wrap-up` skill, part of the GitHub repository anthropics/launch-your-agent.